**We serve some customers through Claude Managed Agents. If I add `anthropic-user-profile-id` there like I do for Messages calls, will that usage be tied to the customer?**

It won't. Claude Managed Agents sessions ignore the user profile ID header, so their usage isn't attributed to any end customer, whatever `uprof_` ID you put in it. This differs from Messages requests on the Claude API, where the header lets Anthropic tell each end customer's traffic apart and apply a safety restriction or ban to one user profile instead of your whole organization.

If you use Claude Managed Agents to serve end customers, contact your Anthropic account team about it.